**Origins: The Personal Stories Behind Cursor, Replit, Cognition and Genspark**

Anthropic's Problem Solvers page introduces several company leaders through a personal starting point. Three of these stories begin at a particular age, and a fourth begins at home.

**Age 12: Michael Truell.** Truell began coding at 12. He went on to become co-founder and CEO of Cursor, an AI-native coding platform whose agents help both engineers and less technical builders ship quality code.

**Age 16: Michele Catasta.** At 16, Catasta set himself the goal of making software open to everyone. A decade of research at Stanford and Google followed, spent training state-of-the-art models in service of that goal. He then joined Replit, where his title is President & Head of AI.

**Age 17: Scott Wu.** Wu was world champion of competitive programming at 17, and for years he wondered whether AI would do what he could. He is now co-founder and CEO of Cognition, which Anthropic's page describes as the team behind the first AI software engineer.

**As a parent: Kay Zhu.** Zhu's story rests on a belief that AI should free people to follow their heart. He is living that belief at home, where his teenage son is studying commercial dance instead of computer science with Zhu's full support. As co-founder and CTO, Zhu built Genspark, an all-in-one AI workspace for business, to make that freedom possible at scale.

Of the four, Truell and Wu are co-founders serving as CEO and Zhu is a co-founder serving as CTO. Catasta is described as having joined his company.